Cutting data in the Claude for Manufacturing plant profile takes one of two forms. It can be the table of figures by material and tool class under `### Machining data`, or it can be a named Autodesk Fusion tool library, recorded in place of the table as `Fusion tool library: <name>` when that is where the plant keeps it. With neither present, hours derived in Fusion run on library defaults, which the `quote-build` skill treats as first-principles and labels that way.